**We have about 1,200 repos in one GitHub org and want a Claude Tag Bundle to write to all of them. Do I list every one?**

A list that long is refused. In the Claude Tag API (beta, Claude Enterprise organizations only), a repository list to which an update adds an entry holds at most 1000 entries. Going over returns `repository_limit_exceeded` with status `400`. The entry `owner/*` in `repositories`, the write access list, grants a whole GitHub organization.

Other caps share that error code. A Bundle can hold access in only so many GitHub accounts, and to only so many repositories in one account. Exceeding those gives this message:

```text
the bundle would hold access in more GitHub accounts, or to more repositories in one, than a bundle can
```

Either way, send a list that's within the limits.